Two conditions must both hold before the Claude API will move a request to a second model by itself. First, a safety classifier has to have refused the request. Second, the request has to carry the `fallbacks` field, since sending the beta header `server-side-fallback-2026-07-01` without that field leaves behavior unchanged. When a retry does run, the caller makes one call and gets one response back. Some refusals still stand, such as those in an excluded category. This beta capability is named server-side fallback, and supported models include `claude-opus-5-5` and `claude-sonnet-5-5`.